Early versions of the Claude for Nonprofits plugin's skills were tested on real work in fall 2026 by fundraisers, operations leads, and chiefs of staff, who told Anthropic what wasn't working so it could revise them. The testers came from many of the roughly 30 organizations that helped build the skills. Those organizations span small regional US teams and international groups active in dozens of countries, cover fields including education, economic mobility, health, and humanitarian response, and count many funders among them. Anthropic calls the group its Design Partner Circle.